The head of sales at a young company sells a research agent built on Claude. Several prospects have told her that their AI budget is already committed to Anthropic, and she wants a way for them to buy her product anyway.

The route is to apply for a listing on the Claude Marketplace. According to Anthropic's announcement of September 23, 2026, a company selling a Claude-powered agent or product applies to list it on the marketplace. Once the product is listed, teams can use a portion of their committed Anthropic spend to buy it.

Two conditions matter for her pitch. The listing comes through an application, and buyers can draw on a portion of their commitment. Companies that Anthropic named in this category at launch include CrowdStrike, Cursor, Harvey, Legora, Lovable and Snowflake.